`/schedule` sets up a scheduled task in Claude Cowork. The user types it in the prompt or opens Scheduled in the Cowork sidebar, and a customized skill then runs against the newest exports automatically. This example runs a customized `/journal-entry` skill from the Finance plugin each week:

```
/schedule Every Monday at 9am, if new subledger exports are in FY26-Close/Intercompany, run /journal-entry against them and write the recon workbook and JE draft to that folder.
```

JE is short for journal entry, and recon for reconciliation.